**A tracker, portal or approval flow with no wait for engineering**

A team that needs an internal app, such as an approval flow, a portal or a tracker, can chat its way to one and does not have to wait on engineering. That is the claim made in a Claude Marketplace partner listing in the enterprise app-building category. The method it describes is conversation, and the Claude-powered platform offering it is Major.